**Why the audience and features may never reach Claude**

In the water-bottle example of the Claude Cookbook orchestrator-workers recipe, the target audience and key features are handed to the Python code but do not appear in the prompts sent to the model. The templates are filled with `template.format(**kwargs)`, and neither `ORCHESTRATOR_PROMPT` nor `WORKER_PROMPT` includes a slot for those values. Adding lines such as these to a template fixes that:

```text
Audience: {target_audience}
Features: {key_features}
```

The slots get filled because `FlexibleOrchestrator` unpacks its `context` dictionary with `**context` when formatting both prompts.